**Reviewing a skill before enabling it** is the safeguard to apply in Claude whenever the skill comes from somewhere less trusted, and that includes a skill shared by a colleague. Start by reading the files bundled in the skill to understand what it does. Give particular attention to code dependencies, to resources such as images or scripts, and to instructions or code telling Claude to connect to potentially untrusted external network sources. Install skills only from trusted sources.